Adaptive thinking, always on, is the only thinking mode that Claude Fable 5.1 has. In this mode Claude Fable 5.1 determines how much thinking a request gets, and the developer influences the depth through the `effort` parameter. It differs from extended thinking, the manual mode controlled with `budget_tokens`. Extended thinking belongs to earlier Claude models, so with Claude Fable 5.1 the control to reach for is `effort`.